**When Claude can't reach an internal MCP server**

A Model Context Protocol (MCP) server kept inside a private network is out of reach for an ordinary custom connector, the kind added to Claude by URL, since Claude connects to it over the public internet from Anthropic's infrastructure. Organizations on Claude's Enterprise plan have a feature to evaluate for this situation: an MCP tunnel. Check whether it suits your setup.